**Can the Claude Security plugin check pull requests automatically, and is it safe to enable on any repo?**

The Claude Security plugin for Claude Code has a GitHub Actions job for this. On a pull request it scans the change, posts a review with suggested fixes, and can block the merge. It can also scan the whole repository on a schedule.

It isn't safe everywhere. Use it only where you trust everyone who can push. Anyone who adds text or code to a pull request's branch can steer the scan, have it run that code, and make it send model requests on the job's credential. By default, the job fails for a pull request from a fork. In a public repository, its output can disclose a live vulnerability.